Two products at a toy manufacturer share an AWS account, and the developer of the instruction-booklet writer wants its policy to name only that product's own area. On Claude Platform on AWS the IAM resource type is `workspace`, identified by an ARN (Amazon's resource identifier) of this form:

```text
arn:aws:aws-external-anthropic:{region}:{account-id}:workspace/{workspace-id}
```

For `{workspace-id}`, the developer uses the tagged ID beginning `wrkspc_`. It is the same value the booklet writer sends in its `anthropic-workspace-id` header, so it can be copied from the app's request settings. The `{region}` segment is always populated and matches the region the workspace is bound to, so the developer fills in that region rather than leaving the segment blank.